A research job in Claude Managed Agents may discover its sites only as it runs, which makes an advance `allowed_hosts` list impossible, and `limited` networking depends on that list for the web tools. The remaining option opens outbound access for everything in the sandbox, web tools or otherwise, and is named `unrestricted`. Because egress is then full, keep secrets and sensitive files away from the sandbox. The user should make this choice knowingly; it should not be made on their behalf.